**Q: I moved my Anthropic resources into a child module and now `terraform init` goes looking for `hashicorp/anthropic` and quits. The root already declares the provider, so shouldn't modules inherit it?**

Declaring it in the root isn't enough. Every module that uses the Anthropic Terraform provider (in beta) has to repeat the `required_providers` entry. When a module lacks it, `terraform init` tries `hashicorp/anthropic` and stops, which is what you're seeing. Add this to the child module:

```hcl
terraform {
  required_providers {
    anthropic = {
      source = "anthropics/anthropic"
    }
  }
}
```

Note that the module's entry has no `version`. The version constraint, such as `version = "~> 0.3.0"`, belongs in the root module. Do the same for any other module that uses the provider.